**Questions and answers: adapting the Zoom plugin's audio capture delegate**

*Where does this code come from?*
It is the Windows example "Raw Audio Capture" in the video-sdk skill of the Zoom plugin, found at `partner-built/zoom-plugin` in Anthropic's knowledge-work-plugins GitHub repository. The C++ captures raw PCM audio from Zoom Video SDK sessions, and the official sample it cites is `VSDK_getRawAudio` from zoom/videosdk-windows-rawdata-sample on GitHub.

*How is the recorder connected to the SDK?*
The example includes `zoom_video_sdk_delegate_interface.h` and applies the `USING_ZOOM_VIDEO_SDK_NAMESPACE` macro. A delegate class derived from `IZoomVideoSDKDelegate` creates an `AudioCapture` object in its constructor, deletes it in its destructor, and forwards two callbacks:

```cpp
void onMixedAudioRawDataReceived(AudioRawData* data) override {
    m_audioCapture->OnMixedAudio(data);
}

void onOneWayAudioRawDataReceived(AudioRawData* data,
                                   IZoomVideoSDKUser* user) override {
    m_audioCapture->OnUserAudio(data, user);
}
```

*Does it record each speaker separately?*
No. `AudioCapture::OnUserAudio(AudioRawData* data, IZoomVideoSDKUser* user)` returns when either argument is null, and in all other cases prints the result of `user->getUserName()` with `std::wcout` without saving any audio. A comment in the method remarks that it could write separate files per user.

*What about sound from a screen share?*
Audio from a screen share with audio comes through its own delegate callback, which can be handled separately if needed. The example leaves the body empty apart from a comment:

```cpp
void onSharedAudioRawDataReceived(AudioRawData* data) override {
    // Handle shared audio separately if needed
}
```